Staff at a veterinary clinic see a list of agent sessions identified by strings such as `sesn_011CZkZAtmR3yMPDzynEDxu7`. The clinic's developer keeps a spreadsheet that maps each ID to a name people can recognize.

The session itself can hold that name. Update Session, the beta Managed Agents endpoint of the Claude API at `POST /v1/sessions/{session_id}`, has a `title` body parameter for the session's human-readable title. It is optional and takes a string or null, with a minimum length of 1 character and a maximum of 500.

```json
{
  "title": "Vaccine reminder drafts"
}
```

An empty string falls below the minimum. If the developer builds titles from longer text, such as an appointment note, he should trim them to 500 characters or fewer. The returned session object includes the `title` field.